# The life cycle of an External Storage record

In the Claude Admin API, an *External Storage* is Anthropic's record of a bucket that you connected for customer-owned storage under Enterprise Frontier Safeguards (EFS), a beta feature. The record is distinct from the bucket in your cloud account. Its `status.type` takes one of four values, and the Claude Console shows a matching label under **Storage destinations**.

A record that has been registered but not activated is `pending_configuration`, which the Console calls **Needs setup**. After activation, while no workspace uses the bucket, the value is `available`, labeled **Ready**. Once one or more workspaces are set to use it, the value is `active`, labeled **Active**. When no workspace uses the bucket any longer but at least one did in the past, the value is `draining`, labeled **Draining**. A draining bucket must be kept, together with Anthropic's access to it.

The Python SDK reads the value by retrieving the record with its ID:

```python
import anthropic

client = anthropic.Anthropic()

storage = client.beta.organization.external_storage.retrieve(
    "estrg_01SDCCSbTxrXDpWc1phhtcfK"
)

print(f"status: {storage.status.type}")
```

Two of these values invite misreading. `available` and `draining` both mean that no workspace currently uses the bucket, and the difference is history: a draining bucket has served a workspace before.

The other misreading concerns `active`. The status can show before any objects have reached the bucket, so a script that prints `status: active` has not demonstrated that Sealed Safety Data is being stored. To check storage itself, look for objects under the bucket's `slab/` folder.